Turning a set of recent Slack messages into a standup update means sorting them first. A message about a project or task that the user discussed or contributed to falls under "What I worked on", while a mention of a plan, a follow-up or upcoming work belongs under "What I'm working on next". A further category, "Blockers", completes the set of three. Claude is given this sorting instruction in step 3 of `standup`, a command of the partner-built Slack plugin in the anthropics/knowledge-work-plugins repository.